# Outcome evaluation on the Managed Agents event stream

Claude Managed Agents reports outcome evaluation as a sequence of events. A client follows it through the Stream Events endpoint of the beta Claude API, `GET /v1/sessions/{session_id}/events/stream`, which takes the `session_id` string in its path and delivers server-sent events typed as `BetaManagedAgentsStreamSessionEvents`.

## The identifier

An outcome enters the session through a `user.define_outcome` input event. The stream echoes that input as `BetaManagedAgentsUserDefineOutcomeEvent`. The echo matters because it holds `outcome_id`, a value generated by the server rather than chosen by the client. Later `span.outcome_evaluation_*` events refer to this id, so a client should record it from the echo.

## One cycle

An evaluation cycle has three visible parts:

1. `span.outcome_evaluation_start` announces that the cycle has begun.
2. `BetaManagedAgentsSpanOutcomeEvaluationOngoingEvent` repeats periodically as a heartbeat while the cycle is in progress. It lets an observer tell a running evaluation from a stuck one during the interval between start and end.
3. `span.outcome_evaluation_end` closes the cycle and reports the verdict along with aggregate token usage.

## Reading the verdict

An end event finishes a cycle, which is not always the end of evaluation as a whole.

| Verdict | Another cycle follows? |
|---|---|
| `needs_revision` | Yes |
| `satisfied` | No |
| `max_iterations_reached` | No |
| `failed` | No |
| `interrupted` | No |

A client that stops listening at the first end event will miss later cycles whenever the verdict is `needs_revision`. A client that keeps listening until it sees `satisfied` has the opposite fault, since three other verdicts also end evaluation.